**DeleteVault and DeleteCredential: the `DELETE` calls**

DeleteVault deletes a vault, and DeleteCredential deletes one credential, meaning an individual secret inside a vault. In the Claude Managed Agents API (beta), both use the HTTP `DELETE` method on the resource's own path. Archiving is a separate operation, made with a `POST` to a path ending in `/archive`.

```
DELETE /v1/vaults/{vault_id}
DELETE /v1/vaults/{vault_id}/credentials/{credential_id}
```